**Q: Everyone on my team recovers from the effort beta error through our gateway except me. I keep getting `Unexpected value(s)` with `effort-2025-11-24`, and I thought Claude Code dropped that value automatically.**

Check your `ANTHROPIC_BETAS` variable. On v2.1.310 or later, Claude Code recognizes a `400` that starts with `Unexpected value(s)` and lists `effort-2025-11-24` for the `anthropic-beta` header, and it resends the request without the value, provided the LLM gateway forwards the error unmodified.

That recovery doesn't help when you listed the value yourself. If `ANTHROPIC_BETAS` contains `effort-2025-11-24`, Claude Code keeps sending it, and an upstream provider that rejects it keeps returning the `400`. Remove that entry from `ANTHROPIC_BETAS` to stop the error.